**Changes that can expose every hidden credential location**

Sandboxed shell commands in Claude Code v2.1.341 or later normally cannot read locations such as `~/.aws` and `~/.gnupg` on macOS, Linux, and WSL2. Two changes can remove that protection for the entire default list at once, not just for one path. The first is disabling filesystem isolation in the Bash sandbox. The second applies on Linux and WSL2, and it is setting the environment variable `CLAUDE_CODE_SUBPROCESS_ENV_SCRUB`.